With default settings, a single dynamic workflow run (beta) on a self-hosted Claude Managed Agents server may launch 1,000 agents and continue for about a day. To contain that cost, have clients put a spending limit on each session whose agent has workflows. Agents still running when the limit is hit complete the model request in progress, which can bring the total to several times a small amount. This limit is the session budget, expressed in cents: "500" is $5.